**What Claude learns from, and where personal data comes in**

Training is the process by which a large language model such as Claude learns the patterns and connections between words and other content. The material includes text, images and multimedia, and the training matters for making the model perform effectively and safely. Anthropic states that its models do not keep text the way a database does and do not simply "mash-up" or "collage" existing content. They identify general patterns in text so that people can create new content, and a trained model has no access to the original training data and does not pull from it.

Four sources of Anthropic's training data may contain personal data:

1. Information that is publicly available on the Internet.
2. Datasets obtained from third-party businesses under commercial agreements.
3. Data supplied by Anthropic's users or by crowd workers.
4. Data that customers allow Anthropic to use to improve Claude, such as Claude Code sessions from the Development Partner Program.

Anthropic does not actively seek out personal data for training. A large share of what is on the Internet concerns people, however, so personal data may end up in the training data incidentally.

When it does, its use is narrow. Anthropic uses it only to help the models learn about language and how to understand and respond to it. The data is not used to contact anyone, to build profiles of people, or to sell or market anything to them, and Anthropic does not sell the information itself to any third party.